**Can I check webhook signatures on the parsed JSON body?**

*My Python framework hands me a dict. I'm building a webhook handler for a Claude Managed Agents self-hosted worker (beta) and have a `whsec_` value from setup. How do these fit together?*

Work from the raw request body rather than the dict. The `whsec_` value is the webhook signing key. Export it on the handler host as `ANTHROPIC_WEBHOOK_SIGNING_KEY` so the handler can verify incoming payloads. Then decode the raw bytes and give them, with the request headers, to `client.beta.webhooks.unwrap()`. A valid signature yields the event; a failed check raises `standardwebhooks.WebhookVerificationError`. Inside `handle(raw: bytes, headers: dict[str, str])`:

```python
try:
    event = client.beta.webhooks.unwrap(raw.decode(), headers=headers)
except standardwebhooks.WebhookVerificationError:
    return {"error": "signature verification failed"}, 401
```

Here `client` is an `anthropic.AsyncAnthropic` instance.